**Q: I thought automatic compaction always fires at a fixed size that Anthropic chose. Is that right?**

Only the default is preset. On the Messages API, threshold compaction (beta, header `compact-2026-01-12`) begins at 150,000 input tokens unless you supply a threshold of your own. You do that with the `trigger` field of the `compact_20260112` edit. This Python value makes the API summarize older context when input reaches 100,000 tokens:

```python
context_management={
    "edits": [
        {
            "type": "compact_20260112",
            "trigger": {"type": "input_tokens", "value": 100000},
        }
    ]
}
```

Here `type` says that the threshold is measured in input tokens, and `value` is the number to reach. Pass this argument to `client.beta.messages.create` together with `betas=["compact-2026-01-12"]`. Note that `trigger` belongs inside the edit object, not at the top level of the request.